`AnthropicAWS`, a platform client in the Claude API Python SDK v2, accepts `auth_token` alongside `api_key` without an error, and it sends the key. Platform clients keep their own credential rules. The standard `Anthropic` client differs: it takes at most one credential and raises `ValueError` for the same pair.

```python
Anthropic(api_key=key, auth_token=token)     # raises ValueError
AnthropicAWS(api_key=key, auth_token=token)  # no error for the pair; sends the key
```